The basic hookify rule file, as laid out by the writing-hookify-rules skill in Anthropic's hookify plugin, has YAML frontmatter followed by a markdown message body. In the template below, the `event` line lists alternatives, and a real rule picks one of them. The fields `name`, `enabled` and `event` are required. An `action` field can also be added, but it is optional.

```markdown
---
name: rule-identifier
enabled: true
event: bash|file|stop|prompt|all
pattern: regex-pattern-here
---

Message to show Claude when this rule triggers.
Can include markdown formatting, warnings, suggestions, etc.
```